A robotics lab wants an agent to run simulation scripts on lab hardware: a Linux server, a Mac, and a workstation where someone prefers building from source. Each needs the program that executes the agent's commands locally.

That program is the prebuilt worker in the `ant` CLI, used for self-hosted sandboxes in Claude Managed Agents (beta). There are three ways to install the CLI. On macOS, Linux, or WSL, use curl:

```bash
curl -fsSL https://platform.claude.com/install/ant.sh | sh
```

On macOS, Homebrew also works:

```bash
brew install anthropics/tap/ant
```

Building from source requires Go 1.26.11 or later. The binary lands in `$(go env GOPATH)/bin`, which must be on your `PATH`:

```bash
go install github.com/anthropics/anthropic-cli/v2/cmd/ant@latest
export PATH="$PATH:$(go env GOPATH)/bin"
```

The lab can use curl on the Linux server, Homebrew on the Mac, and Go on the workstation. Running `ant --version` afterward checks each installation.